# Code review: handling absent fields in Compliance API activities (Python)

This Python function summarizes items from the `data` array returned by `GET /v1/compliance/activities`, already parsed into dictionaries.

```python
def summarize(a):
    if a["type"] == "trusted_device_revoked":
        return f"removed {a['trusted_device_id']}"
    if a["type"] == "tunnel_created":
        return f"token {a['tunnel_token_id']}"
    if a["type"] == "tunnel_token_minted":
        return f"limited to {a['tunnel_id']}"
```

**Device removal.** `trusted_device_id` exists only when a single trusted device was removed. When a security action removes all of a user's trusted devices at once, that field is absent and `revoked_count` gives the number removed.

**Tunnel creation.** On `tunnel_created`, `tunnel_id` is always there, but `tunnel_token_id` is set only if creating the MCP tunnel also issued its token (returned once in the create response). It is missing when the token is revealed separately.

**Token creation.** `tunnel_token_minted` records a new access token for MCP tunnels. Its `tunnel_id` names the one tunnel the token is limited to, and a token without that limit has none. Use `token_id` as the identifier; `token_name` is optional.

**Shared fields.** These activities each include `actor`, one of 12 actor types such as `APIActor`, `UserActor` or `UnauthenticatedUserActor`. By contrast `type`, `id` and `created_at` are optional, and `organization_id` and `organization_uuid` are optional and nullable, so `a["type"]` should become `a.get("type")`.

```python
def summarize(a):
    kind = a.get("type")
    if kind == "trusted_device_revoked":
        if a.get("revoked_count") is not None:
            return f"removed {a['revoked_count']} devices"
        return f"removed {a.get('trusted_device_id')}"
    if kind == "tunnel_created":
        token = a.get("tunnel_token_id") or "not issued at creation"
        return f"tunnel {a['tunnel_id']}, token {token}"
    if kind == "tunnel_token_minted":
        scope = a.get("tunnel_id") or "not limited to one tunnel"
        return f"token {a['token_id']}: {scope}"
```